**Getting a plan back in a new VS Code session**

Suppose a new Claude Code session in VS Code begins without the plan file, and the work still depends on that plan. The remedy is a request inside the new session: have Claude write the plan once more. Claude Code announces this situation in VS Code with the message `Plan not copied: The new session starts without a plan file.`